**Egyptian Goddess and the ordinary-observer test**

*Egyptian Goddess, Inc. v. Swisa, Inc.*, 543 F.3d 665 (Fed. Cir. 2008) (en banc), supplies the design patent infringement test used by the infringement-triage skill (ip-legal plugin, anthropics/claude-for-legal). It asks whether an ordinary observer, familiar with the prior art designs, would be deceived into thinking the accused design is the same as the patented design. The comparison is of overall ornamental appearance, not individual elements. The accused product must appropriate the novelty distinguishing the patented design from the prior art, and "point of novelty" survives as a guidepost inside the test, not as a separate test.